Get Spend Limit Increase Request is the Claude API endpoint that retrieves a single spend limit increase request. It uses the GET method, and the request's ID goes into the path in place of the `{spend_limit_increase_request_id}` parameter. It differs from the list endpoint, whose path stops before the ID segment.

```
GET /v1/organizations/spend_limit_increase_requests/{spend_limit_increase_request_id}
```